A tool that calls Claude internally makes a model request, and so does a subagent, a background worker or a retry handler. Safety classifiers, the checks Claude Platform runs on requests and responses, can decline such requests and return `stop_reason: "refusal"`. For users to get an answer from another model whichever route the request took, every one of those callers has to carry its own refusal fallback.